While drawing an architecture diagram for a video-transcoding assistant, a developer needs to mark which data crosses over to Anthropic. In Claude Managed Agents (beta), the answer depends on the environment, meaning the place where the agent's tools and code run.

| Data | Cloud environment | Self-hosted sandbox |
| --- | --- | --- |
| Conversation history | Reaches Anthropic | Reaches Anthropic |
| Tool results | Reach Anthropic | Reach Anthropic |
| Skills | Reach Anthropic | Reach Anthropic |
| Memory stores | Reach Anthropic | Reach Anthropic |
| Sandbox contents | Files and state reach Anthropic | Files and processes stay on your worker |

The worker is the program you run to carry out tool calls. With self-hosting, video files in the sandbox remain on it, while any output a command returns as a tool result goes to Anthropic.